**Q: How do I launch the OAuth-protected Python MCP example, and what port does it use?**

The Python example server in the Model Context Protocol (MCP) authorization guide runs over the Streamable HTTP transport on port 3000. Its `server.py` ends like this, where `mcp` is the `MCPServer` instance from the MCP Python SDK:

```python
if __name__ == "__main__":
    mcp.run(transport="streamable-http", port=3000)
```

Start it from a terminal:

```bash
python server.py
```

Clients then connect to `http://localhost:3000/mcp`. Before the first run, replace the placeholder `ISSUER` and `METADATA_URL` values with those of your authorization server. The example fetches that metadata at startup and exits if the authorization server can't be reached.